**Q: I'm new to skills and saw "Reader Claude" mentioned in Anthropic's doc-coauthoring workflow. Who is that, and why bring in a second Claude at all?**

Reader Claude is a fresh Claude instance used in Reader Testing, Stage 3 of the doc-coauthoring skill in the anthropics/skills repository. It has no context bleed from the authoring conversation, meaning none of the background you shared while writing carries over to it. The stage's goal is to verify that the document works for readers. The skill describes what this catches as blind spots: things that make sense to the authors but might confuse other people reading the document.